**We're offering Enterprise Frontier Safeguards to customers. How do I work out how many Claude user profiles to create?**

I was about to loop over our accounts and start creating them.

**Answer:** Classify each offering before you run that loop. On Claude Platform, a user profile lets Anthropic tell one end customer's requests apart from yours and from other customers'. Two situations call for classification as the first step:

- You offer end customers Enterprise Frontier Safeguards.
- You offer end customers zero data retention (ZDR) on certain models.

In either case, the classification of each offering sets how many user profiles you need, so the count comes after it. If you aren't sure about part of your product, ask your Anthropic account team, or Anthropic support if you don't have one.